An app shouldn't assume that a failed approval was a deliberate refusal. One person may have pressed **Cancel**, which makes no connection. Another may have been unable to proceed, because the page has no organization to offer someone without an Admin or Billing role in any organization that's eligible to link. When either one returns to the app, Linked billing, a Claude API beta, delivers the same error, `access_denied`, and other causes can produce it too.